**What exactly is Claude for Excel? Is it a separate app I copy my spreadsheets into?**

It's an add-in that runs inside Excel, so nothing needs copying out to another program. Claude for Excel brings Claude into your spreadsheet workflow and works with the workbooks you have open. You can ask it questions about a workbook, have it change assumptions while the relationships between formulas stay intact, get help debugging errors, and have it build a model or fill in an existing one. All of that happens without leaving Excel. The add-in is available on the Pro, Max, Team, and Enterprise plans.